CONTRIBUTING.md in the anthropics/claude-cookbooks repository lists four things that belong in a pull request description for Claude Cookbooks. The author states what changes were made, explains why they were made, describes how to test them, and gives the numbers of any related issues. These items go in the description, while the title follows conventional commit format.